The ZIP for a surveying firm's map-annotation plugin is only 2 MB, far below every size cap, yet the upload is refused. A forgotten debug log inside it repeats the same few lines for hundreds of thousands of rows.

The refusal comes from the content scan. While content scanning is on, the Plugins API for Claude Enterprise organizations returns `400` for such an upload, with a `message` saying that the files are too repetitive. The scan refuses a version whose files together unpack to more than 50 times the size of the archive that Anthropic stores for it. Anthropic can change this limit.

The rule concerns the ratio of unpacked size to stored size, so a small archive can still fail. The developer should remove or shorten the repetitive file, which is often a log or a data file, and then upload again.